**The rubric as the only lever on the grader**

The rubric in Outcomes, a Claude Managed Agents (beta) feature, is your sole control over the grader, the agent that checks the writer's work. The default way it goes wrong is a grader that approves everything. Given "check that the brief covers demand charges," the grader can skim, spot a paragraph and confirm it, so most first drafts pass and the revision loop never runs. Wording such as "confirm it states a $/kW figure or a % of operating cost" obliges the grader to produce evidence.